**Claude Cowork: delegation as a way of working**

Claude Cowork is Anthropic's product for handing off work. Its working pattern has three parts. You brief Claude on a task, you step away, and you return to results that are ready for your review. Handing a task over does not end your involvement, because the work can be steered from anywhere and the output comes back for you to look over.

Cowork is meant for multi-step work, meaning jobs made of several stages. Delegating that kind of work to Claude involves four activities:

1. Setting up workspaces.
2. Giving Claude context.
3. Running task loops.
4. Using plugins, which cover research, documents, and browser tasks.

Plugins in Claude can be shaped to fit the person or team that uses them. One route is to customize a plugin that already exists. The other route is to build a plugin from scratch.

Before any delegation happens, a new user completes three setup steps. The first is to open Claude. The second is to run the guided setup. The third is to point Cowork at where the work lives. Once those are done, the first task can be briefed.

*Review questions*

- What does a person do between briefing Claude in Cowork and reviewing the results? (They step away, and they can steer the work from anywhere.)
- Which kinds of tasks do plugins serve in Cowork? (Research, documents, and browser tasks.)
- What is the last setup step before the first task? (Pointing Cowork at where the work lives.)